Omar writes technical manuals and has perfected a set of instructions for turning messy documents into clean Markdown. The instructions live in a text file on his laptop, and he wants them available to anyone whose app connects to his team's Python server.

Because the server uses MCP (Model Context Protocol), he can publish the instructions as an MCP prompt. In a Python MCP server, a prompt is defined with the `@mcp.prompt` decorator placed on a function. In Omar's case, the decorator names the prompt "format", and a function called `format_document` implements it, producing the prompt that rewrites a document in Markdown. Clients request the prompt by its name, "format", and the arguments they send, such as `doc_id`, arrive at the prompt function as keyword arguments.